Scores for a Claude-powered crossword-clue generator wobble between runs, and the developer's rule of thumb is that anything over two points is probably real. She wants a measured threshold in place of that guess.

The `/claude-api hillclimb` workflow calls this threshold the noise floor. It is the half-width of the paired-difference confidence interval on the target metric, the number she has chosen to move. It is computed at the current n × R, where n is the number of cases and R is the number of reps.

The input is the baseline at the rep count it really ran with. If her baseline covered 40 clues with 3 reps each, the noise floor is the one for 40 × 3, even if she plans larger runs later. Before round 1, she sets it beside the headroom (ceiling minus baseline) and the smallest improvement she would act on.